Existing code headed for Claude Opus 5.6, Claude Fable 5.2, or Claude Mythos 5.2 should be reviewed against the target model's breaking changes before the move, and Anthropic's migration guides cover those changes. If the organization holds a ZDR arrangement, short for zero data retention, one more item comes ahead of first use on Claude Platform: the data retention requirements of the chosen model.